# Easily confused: Amazon Bedrock and Claude Platform on AWS

"We run our agents on AWS" can describe two different arrangements, because Claude Managed Agents is in beta on both Amazon Bedrock and Claude Platform on AWS. Find out which one is meant before giving any advice about environments.

**Amazon Bedrock.** AWS is the operator of the Managed Agents service here. The agent's built-in tools execute in your own AWS account or on your own machine. For setup instructions, follow AWS's documentation.

**Claude Platform on AWS.** Anthropic operates the service, just as it does on Claude Models on Google Cloud (Anthropic managed). You pick between a cloud environment, where Anthropic runs the sandbox, and a self-hosted sandbox, where a worker program of yours runs the agent's bash and file tool calls. Three differences, shared with the Google Cloud platform, bear on that pick:

1. The self-hosted worker authenticates with the platform's credentials, not with an environment key.
2. Memory stores can be used only by sessions in a cloud environment.
3. MCP tunnels, a research preview way to reach private MCP servers, are unavailable with either environment type, since they exist only on the Claude API.

The first difference changes a setup step. In the general self-hosting procedure, you generate an environment key in the Claude Console, and storing and rotating that key becomes your job. A team on Claude Platform on AWS or Claude Models on Google Cloud (Anthropic managed) has no such key for its worker.

A quick way to sort a colleague's question is to ask who operates the service. If the answer is AWS, the platform is Amazon Bedrock and AWS's documentation is the place to start. If Anthropic operates it on AWS, the three differences above apply.